**Q: My real prompts have a system prompt, thinking and tool definitions. Can I include all that when counting Claude tokens on Google Cloud (Google managed), or only the messages?**

You can include them. The Google managed request body for the Token Count API (beta Messages API) takes `messages`, `system`, `thinking` and `tools` alongside `anthropic_version` and `model`. In Anthropic's example, `system` is an array of text blocks, `thinking` is `{"type": "adaptive"}`, and each tool has a `name` and an `input_schema` describing its inputs.

```json
{
  "anthropic_version": "2026-10-21",
  "model": "claude-opus-5-5",
  "messages": [{"content": "Hello, world", "role": "user"}],
  "system": [{"text": "Today's date is 2024-06-01.", "type": "text"}],
  "thinking": {"type": "adaptive"},
  "tools": [
    {
      "input_schema": {
        "type": "object",
        "properties": {
          "location": {
            "description": "The city and state, e.g. San Francisco, CA",
            "type": "string"
          }
        },
        "required": ["location"]
      },
      "name": "name"
    }
  ]
}
```

Post this body to the URL ending in `count-tokens:rawPredict`.